Outcomes and MCP tools are two extensions that the Chat SDK × Claude Managed Agents quickstart suggests for its research analyst. With outcomes, each brief is graded against a rubric before it sends, by using a `user.define_outcome` event in place of `user.message`. With MCP tools, an external data MCP server is wired in: `mcp_servers` and `mcp_toolset` go on the agent, credentials are kept in a vault, and `vault_ids` goes on the session.